The Delulus Director plugin, which provides course guidance for students of the Delulus Productions filmmaking course, has two included items on its Claude marketplace listing. One is a connector that carries the plugin's own name, Delulus Director, and connects to director.delulus.productions. The other is a component named course-routing.